**Reaching old conversations when the government web app won't open**

An agency employee who wants conversations or projects from the old browser app has no way to open that app again, because Claude for Government Web has been retired. What remains is a way to copy the data into Claude Desktop, the app that agencies use with Claude for Government after the move. Users can still run that copy, and it is called the Claude for Government Web import.